**Can one instant-retry branch cover every streaming failure?**

*I catch `APIConnectionError` and `RateLimitError` together and resend straight away. Same thing, right?*

They report different problems and call for different responses. While streaming from the Claude API in Python, `anthropic.APIConnectionError` means the connection was lost, and the remedy is to retry. `anthropic.RateLimitError` means you are being rate limited, and you should wait before retrying. An immediate resend skips that wait, so give each exception its own branch:

```python
try:
    with client.messages.stream(
        model="claude-opus-5-6",
        max_tokens=64000,
        messages=[{"role": "user", "content": "Explain recursion"}]
    ) as stream:
        for text in stream.text_stream:
            print(text, end="", flush=True)
except anthropic.APIConnectionError:
    print("\nConnection lost. Please retry.")
except anthropic.RateLimitError:
    print("\nRate limited. Please wait and retry.")
```